A localization engineer needs the same check run across dozens of independent translation files. His old setup split such work among several helpers at once, but since upgrading the model mostly handles it alone.

According to Anthropic, Claude Opus 4.7 spawns fewer subagents by default than Opus 4.6 and tends to be more judicious about when to delegate work to them. When a use case benefits from parallel subagents, such as fanning out across files or independent items, Anthropic recommends spelling that out, and gives this example prompt:

```
Do not spawn a subagent for work you can complete directly in a single response (e.g., refactoring a function you can already see). Spawn multiple subagents in the same turn when fanning out across items or reading multiple files.
```

His translation files are the fan-out case in the second sentence.